**Compaction tokens and top-level `usage`**

In Claude's beta Messages API (`POST /v1/messages`), a `compaction` entry in `usage.iterations` records the tokens used by the compaction operation, the server-side request that summarizes the context being closed. Those tokens are not included in the top-level `usage` fields. The values of `usage.input_tokens` and `usage.output_tokens` therefore leave them out, and the `compaction` entry is the place to read them.